**Design note: planning around a listing in Anthropic's Connectors Directory**

*Context.* Our team runs an MCP server and intends to list it as a connector in the Connectors Directory, the catalog where Claude users find MCP servers. This note records four properties of the directory that shape our plan.

*One listing, all surfaces.* The directory is a single catalog shared by claude.ai, Cowork, Claude Desktop, Claude Mobile, and Claude Code. We plan for one entry, not a separate entry per product.

*No domain-verification task.* An early draft scheduled time to prove ownership of our domain with a DNS record or a `.well-known` file. Anthropic's directory doesn't ask for that proof. The requirement belongs only to the open MCP Registry, so the task is removed unless we decide to list in that registry too.

*The setup help link is fixed.* When a user sets up a connector inside Claude, the setup flow shows a link to help docs. Partners can't customize that link, which means we can't point it at our own guide, and our plan shouldn't depend on doing so.

*Placement can't be bought.* The directory ranks entries by usage, much as other app stores do. Claude accepts no payment for recommending a connected app, and there is no sponsored ranking, paid placement, or advertising. The budget line for promoted placement is deleted.